Mei is used to triggering a mod's "commit" button with one keystroke when she runs Claude Code in a terminal. (A mod is an add-on that can draw panes and buttons in a session.) She moves to the Claude Code extension for VS Code, where the same button is drawn, but the keystroke has no effect.

The cause is the app. In the VS Code extension, mod buttons have no hotkeys, so changing the button's `hotkey` value won't bring the shortcut back there.

Mei has two ways to use the button: click it, or press Enter on it once it has focus. Dead hotkeys in a terminal session have different causes, such as a pane without keyboard focus, a collapsed band above the prompt, or two mods' rows sharing one key.